An engineering manager starting a shift wants to see which of her team's automated checks in Datadog are currently firing. These checks are monitors, and the datadog-api skill's reference in Anthropic's claude-tag-plugins repository lists four ways to read them.

`GET /api/v1/monitor/search` fits her question, because it does faceted search with a `query` such as `status:alert team:foo`. It also takes `page`, `per_page` and `sort`, and returns `monitors[]` plus `metadata`. `GET /api/v1/monitor/groups/search` does the same per alert group.

For a plain list, `GET /api/v1/monitor` returns all monitors and accepts `monitor_tags`, `tags`, `name`, `with_downtimes`, `page`, `page_size` and `group_states`, whose values are `all`, `alert`, `warn` or `no data`. When she has found one that needs attention, `GET /api/v1/monitor/{id}` fetches that single monitor and also accepts `group_states`.